**Machining data in Step 7 of the Claude for Manufacturing `onboarding` skill**

Step 7 of `onboarding`, the setup skill of the Claude for Manufacturing plugin, captures the machining data from which the `quote-build` skill derives hours. It covers machine classes with their work centers, cell, setup hours and tool-change time; cutting data per material and tool class (SFM and chip load), or the name of the plant's Autodesk Fusion tool library; the variance-flag threshold; and the stale interval for cost history. A routing or asset export from Step 2 (bulk document intake) or Step 3 (export folder and dropped files) answers most of this as "confirm or correct."